An analytics startup is writing its own compose file to connect a metrics MCP server to Claude. The first draft runs containers as root, uses floating image tags and lets logs grow without limit.

The reference manual-flow compose file for MCP tunnels on Claude Platform (research preview) is a tighter starting point. It pins the `cloudflared` and `mcp-proxy` images by SHA-256 digest (`@sha256:`) and gives both services these settings:

```yaml
restart: unless-stopped
user: "65532:65532"
read_only: true
security_opt:
  - no-new-privileges:true
cap_drop:
  - ALL
stop_grace_period: 30s
logging:
  options:
    max-size: "10m"
    max-file: "3"
```

Each container runs as non-root on a read-only filesystem, with privilege escalation disabled and all Linux capabilities dropped. The remaining lines set the restart policy, a 30-second stop grace period and log rotation. This is one reference approach, and the startup is responsible for adapting it to its own security requirements.